**My design system refused to move to Claude. What are the steps to fix it?**

You do the repair in standalone Claude Design (claude.ai/design), and anyone who can edit the design system can fix problems with its files or size:

1. Open the design system in the standalone version.
2. Find the card titled "Check whether this design system can move to Claude" and click "Check."
3. Fix each file that the check lists.
4. Click "Check again," repeating until the card says "Nothing found in the way."
5. Move the design system the same way you would move a project.

If you lack edit access, ask the design system's owner.